Jonah wrote a `Notification` hook that plays a loud chime when Claude Code has a permission request he hasn't answered. It serves him well in the terminal. In the VS Code extension, where he is usually reading the request already, the chime only annoys his office mates, and he has been muting his speakers.

Setting the environment variable `CLAUDE_CODE_DISABLE_PERMISSION_PROMPT_NOTIFY_HOOKS` to `1` stops Claude Code from running `Notification` hooks for unanswered permission requests in sessions where it sends them to the Agent SDK's `canUseTool` callback. That is how Claude Desktop and the VS Code extension host Claude Code. It requires v2.1.233 or later.

```json
{
  "env": {
    "CLAUDE_CODE_DISABLE_PERMISSION_PROMPT_NOTIFY_HOOKS": "1"
  }
}
```

The variable has no effect in terminal sessions, so his chime keeps working there.